A support technician is moving a team's laptops to Claude Desktop's own SSH library by setting `sshTransport` to `builtin` (Claude Desktop 1.52386.0 or later). A developer on the team asks whether his custom port, login name and key file will still be picked up for remote sessions.

They will. When the built-in SSH client makes the connection, Claude Desktop applies six things from the host's entry in `~/.ssh/config`: the hostname, port, user, identity file, SSH agent and `ProxyCommand`. Two cautions apply. `ProxyJump` works only with the OpenSSH client, so a bastion route needs a `ProxyCommand` instead. An identity file that has a passphrase is skipped by the built-in client, so the developer should load that key into the SSH agent or use an unencrypted key.